**Our MCP server generates a skill on the fly, so there's no fixed file list. If we support directory reads, does that make it as verifiable as a static skill?**

It doesn't. In SEP-2640, the MCP Skills Extension (Final, created 2026-04-23), a dynamically generated skill has `"resources": "dynamic"` in its entry in place of a manifest of files and digests. `resources/directory/read` is how such a skill's files get discovered at all, so declaring `directoryRead: true` lets agents find them.

Discovery does not add the integrity that the entry lacks. The skill still offers no content integrity and cannot be content-bound, meaning an approval cannot be tied to its content. A host MAY decline to load it, whether or not your server answers directory reads.